Anthropic support is the contact for Claude Console organizations whose data settings keep them from submitting connectors in the Console. Such settings include zero data retention, HIPAA readiness, and a customer-managed encryption key. An organization in that position contacts support in place of making the Console submission. This holds for sign-up from your connector, the beta feature in which Claude offers **Continue with Claude** in a dialog box to people who add your connector.